**How to install the MCP tunnel Helm chart with programmatic access**

MCP tunnels on Claude Platform are in research preview. The Anthropic Helm chart installs the tunnel stack on a Kubernetes cluster. With programmatic access, a setup component in the chart authenticates through Workload Identity Federation and provisions the credentials.

Start by saving the chart's default values to a file you can edit:

```bash
helm show values \
  oci://us-docker.pkg.dev/anthropic-public-registry/charts/mcp-tunnel \
  --version 2.1.0 > values.yaml
```

Once `values.yaml` holds your federation settings and routes, render the manifests so you can review them before anything reaches the cluster:

```bash
helm template mcp-tunnel \
  oci://us-docker.pkg.dev/anthropic-public-registry/charts/mcp-tunnel \
  --version 2.1.0 \
  -n mcp-tunnel \
  -f values.yaml > rendered.yaml
```

Then install:

```bash
helm install mcp-tunnel \
  oci://us-docker.pkg.dev/anthropic-public-registry/charts/mcp-tunnel \
  --version 2.1.0 \
  --namespace mcp-tunnel --create-namespace \
  -f values.yaml
```

Expect this last command to wait. The setup component is a Helm pre-install hook Job, and `helm install` does not return until that Job has finished. When the Job succeeds, Helm removes it for you.

If you left `tunnel.id` empty, the setup component created a new tunnel. It lives in the workspace that your federation rule targets, which is the organization's default workspace unless you set `api.wif.workspaceId`. The tunnel's ID and domain are now in a Secret named `mcp-tunnel`. Print the domain, which you need for verifying the deployment, with this command:

```bash
kubectl -n mcp-tunnel get secret mcp-tunnel \
  -o jsonpath='{.data.tunnel-domain}' | base64 -d
```

The Claude Console shows the same domain on the tunnel's detail page. Open it from the MCP tunnels page, with the tunnel's workspace chosen in the sidebar's workspace picker.